The contract-review skill in Anthropic's Small Business plugin has a worked SaaS example that marks a low vendor liability cap as a red flag, meaning a term to push back on before signing. The clause limits the vendor's liability to amounts the customer actually paid in the three months preceding the claim, which in the sample contract is USD 600. If a vendor data breach exposes client data, recovery stops at that amount regardless of actual damages. The example calls this inadequate for a consulting firm handling client information.